Calling the Claude API straight from a browser produces a cross-origin (CORS) request and puts the key where any user of the page can read it. The API refuses such a request unless one specific header is present, and some organization and workspace settings still block it when the header is there. TypeScript SDK users get the header by setting `dangerouslyAllowBrowser` to `true`. The header is:

```
anthropic-dangerous-direct-browser-access: true
```